A logistics startup renames its support-agent sessions with a script that calls `api.anthropic.com`. Two new clients want the same tooling, one on AWS and one on Google Cloud, and the lead developer, Priya, wonders whether she needs a different operation for each.

She does not. The Managed Agents Update Session operation, a beta endpoint (`POST /v1/sessions/{session_id}`) that changes fields such as a session's title, can be called in three places: directly at `api.anthropic.com`, on Claude Platform on AWS, and on Google Cloud (Anthropic managed). Three things vary between the curl examples:

- **Base URL:** `api.anthropic.com`, `aws-external-anthropic.$AWS_REGION.api.aws` or `claude.googleapis.com`.
- **Authentication:** an Anthropic API key as a Bearer token, AWS SigV4 request signing, or a Google access token.
- **Workspace:** the AWS call sends an `anthropic-workspace-id` header, while the Google Cloud call puts the workspace ID in the URL path.